**Minimum seats for Claude Enterprise? We have 30 people.**

With 30 people you meet the minimum for a self-serve Claude Enterprise plan, which requires at least 20 seats. You buy that one online at claude.ai/create/enterprise, with no sales conversation needed. The other route, a sales-assisted Enterprise plan, is purchased through Anthropic's Sales team at claude.com/contact-sales and has a higher floor of 50 seats, so 30 seats falls below it. Picking self-serve costs you nothing in functionality, because the two routes carry identical features and identical seat pricing. They differ in purchasing, payment options and plan management.